`pg_stat_activity` is what you check in your database before starting a new release of self-hosted Claude Managed Agents on Kubernetes. It should show no long-running query and no long-running transaction. The check matters because of the startup order: the new release first performs its migration, a change to the database schema, and starts your server only after that. Either kind of long-running activity can block the migration.